A lab technician who writes the occasional script wants to attach an outside server to her coding assistant. She has never done it before and would prefer to be walked through it one question at a time rather than compose the whole thing herself.

Claude Code 0.2.32 added an interactive MCP setup wizard for people in her position. Claude Code is Anthropic's agentic coding tool for the terminal, and MCP servers are servers that users add to it. Running the command below added MCP servers through a step-by-step interface:

```bash
claude mcp add
```

The wizard did not stay the recommended route. Version 0.2.108 deprecated the MCP wizard interface in favor of other MCP commands, so her instructions apply to the releases before that change.